**Two ways a body check can miss the body**

Chunked requests carry no `Content-Length`, so a rule on Claude Code's self-hosted Agent Proxy that skips the body whenever that header is absent would overlook them; the body has to be read regardless. Splitting the work across several reads of standard input is the other trap, because a later read may not see the headers or body. A request hook (the executable named `request`) avoids it by taking the request line and then consuming everything it checks with a single command, a rule known as "read once".